**What happened to "Needs approval" for connectors?**

*I remember setting connectors to "Needs approval" in our Claude Enterprise custom roles, but I can't find that choice anymore. Was it removed?*

It was renamed. "Needs approval" is now called Always ask. When you configure connectors (integrations your organization has added, such as Slack or Google Drive) for a custom role, the three options are Always allow, Always ask, and Blocked.

One choice can be applied to all connectors at once, or you can customize the setting per connector or per individual connector tool. For example, a role could use Always allow for Google Drive and Always ask for Slack. These settings are on the Connectors tab of the role editor.